**Get Slack Channel and `include_inherited`**

Get Slack Channel is a Claude Tag API request (beta, Claude Enterprise only) that takes a channel's `slch_` ID, found by filtering a list with Slack's own IDs. When `include_inherited` is left out, the response carries stored values only, and a setting that the channel inherits appears as `null` in the JSON. Java and PHP call the parameter `includeInherited`, while C# and Go call it `IncludeInherited`. To learn whether Claude is on, read what applies in the channel instead of relying on stored values.